The founder of a small bakery delivery service wants a landing page that works and does not resemble every other machine-generated site. The `frontend-design` skill, the third example in Anthropic's November 19, 2025 article "How to create Skills", is written for that aim. A skill is a set of custom instructions for Claude, and this one guides the creation of distinctive, production-grade frontend interfaces that avoid generic "AI slop" aesthetics. Its description gives the trigger:

```
Use this skill when the user asks to build web components, pages, or applications.
```

A landing page fits that condition. The skill tells Claude to implement real working code with exceptional attention to aesthetic details and creative choices. The founder supplies the requirements and may add context about the purpose, audience or technical constraints.